**Q: My gateway accepts webhooks only from known MCP servers. Is the HMAC signature enough to tell which server sent a delivery?**

No. In SEP-3415, the MCP Events Extension (created 2026-10-05, Final), the HMAC is symmetric and its secret is shared with the endpoint, so it cannot prove which server sent a delivery. A gateway that allowlists known servers needs asymmetric signatures, which is how a server proves its identity to the endpoint.

Asymmetric signing is optional, to avoid imposing key management on simple and serverless servers, so don't assume every server offers it.

Be careful where the key comes from. It has to come from an origin the client already authenticates, never from the delivery itself. Otherwise your allowlist becomes trust-on-first-use.